The CRM step of the prospect-intake skill, in Anthropic's Claude for Financial Advisors plugin, begins with an extra lookup when the advisor chose in Step 1 to upload the prospect's files rather than have Claude search connected tools. Claude is told to look first for a CRM's tools. Where a CRM is connected, it searches that CRM for the prospect and confirms the match. When there are two CRMs, it also asks the book-of-record question, meaning which system the advisor names as book of record.